**When a session runs out of work with calls outstanding**

An unanswered custom tool call or confirmation request can be the last thing holding up a Claude Managed Agents session (beta). Once nothing else is left to do, the session goes idle and tells you which calls it is waiting for. The notice is a `session.status_idle` event carrying the stop reason type `requires_action`, and the IDs of the pending calls are in `stop_reason.event_ids`. Sessions using async tools differ: the agent may continue meanwhile, so the notice can be late or absent.